**A leftover relay on the runner's machine**

While repurposing an old Linux VM for Claude Code sessions, Olu finds a small relay program that a former teammate left listening on a local port and passing requests onward. He has loaded the firewall rule and wonders whether it already covers the relay.

It doesn't. The nftables runner egress rule, which confines a self-hosted runner to the self-hosted Agent Proxy (public beta), blocks a resolver on port 53 but allows other local listeners. In the `runner` chain, these lines decide it:

```text
meta l4proto { tcp, udp } th dport 53 reject
oif "lo" tcp dport 22 reject
oif "lo" accept
```

Loopback traffic other than DNS and SSH is accepted, so Olu must stop any local listener that forwards traffic, including this relay.